**Why does the form for a new MCP group ask about overlap with other groups?**

That question traces back to SEP-1302, a Specification Enhancement Proposal (SEP) created on 2025-08-05 that now has Final status. It formally defined Working Groups and Interest Groups in Model Context Protocol (MCP) governance. Requests for new group spaces did not always make it obvious why another group was needed, so the creation templates gained prompts such as "flag potential overlap with other IG's", where IG means Interest Group. The purpose was twofold: keep the boundaries between groups clear, and let community moderators and maintainers decide centrally what the right layers of abstraction are. The SEP is preserved as a historical record and does not reflect later changes.